Quitting and reopening Claude Desktop clears the proxy that Claude Desktop on 3P has remembered for the inference endpoint. This is the remedy when new sessions continue to use a proxy after the device has left that proxy's network. The app otherwise keeps handing out the earlier proxy while the OS or PAC (proxy auto-configuration) answer is direct, SOCKS, or absent.